**Sending a saved message without retyping it**

When people want to send Claude a message that has already been written, they don't have to type it again. The message can be stored on an MCP server, and Claude Code or the Claude app will show it in a menu, ready to be picked and sent. A message that a server stores and offers this way is called a prompt, so the MCP feature to reach for is the server's prompts.